**Checking what last night's run said**

A scheduled Python job on Ravi's build machine ran an agent overnight. He never saved an ID for the run, and this morning he wants to see how the conversation went.

Two synchronous functions in the Python Agent SDK cover it. `list_sessions()` sorts past sessions newest first, so `limit=1` yields the most recent one, and leaving out `directory` covers all projects. `get_session_messages()` then takes that session's ID and returns its messages. The list of sessions may be empty, so Ravi tests it before reading index 0.

```python
from claude_agent_sdk import list_sessions, get_session_messages

sessions = list_sessions(limit=1)
if sessions:
    messages = get_session_messages(sessions[0].session_id)
    for msg in messages:
        print(f"[{msg.type}] {msg.uuid}")
```

Each printed line shows the role in `msg.type`, either `"user"` or `"assistant"`, followed by the unique message identifier in `msg.uuid`.